**My lead says cheap-first routing always sacrifices some solved tasks to save money. True for Claude Opus 5.5 on code?**

It wasn't true in Anthropic's measurements on its SWE-bench Pro subset. Effort is the per-request setting that trades cost for intelligence. Running Claude Opus 5.5 at `low` effort first, then sending only the failed tasks through again at `high`, solved 96.4% to 97.5% of problems across run pairings for about $0.17 USD. One pass with everything at `high` solved 94.8% to 95.8% for $0.29 USD.

The two-pass policy won on both counts: even its worst pairing beat the best single-pass result, and it cost less. The policy needs a way to tell which attempts failed. The benchmark is also public, so confirm the result on your own tasks.